Every Friday, a script at a beekeeping-supply store posts one sentence to the team chat about its product-advice assistant on Claude Platform. The developer wants accurate wording for weeks when the query for Anthropic staff views returns nothing. The workspace writes to the store's own bucket.

The query reads `anthropic_access` events, the Access Transparency records in the Compliance API Activity Feed. An empty result shows no access by Anthropic personnel, with three limits:

- It holds only for what Access Transparency covers, which isn't every piece of data in the organization.
- An event can arrive up to 2 business days after the access, so recent days may still change.
- On Claude Platform, data in customer-owned storage currently has no Access Transparency record, so the empty result says nothing about it.

A fair sentence reads: "No recorded access so far for covered data; the bucket isn't included."